**Review comments: an exporter for Compliance API session transcripts**

These comments concern a proposed exporter that reads local sessions (on users' machines) and remote sessions (in the cloud) from the Compliance API and writes them to a searchable archive.

**1. The design expects a download of each file that Claude read.** Transcripts never return raw file bytes. File names and textual file contents surface through tool-call inputs and outputs, so parse those. Images, PDFs, and other binary or structured blocks need two code paths. A local session gives a placeholder `text` block, such as `[image content not shown]`, with `truncated` set to `true`. A remote session drops non-text blocks.

**2. Artifacts are being searched for in assistant text.** Generated artifact content sits inside tool-call inputs in both session types. Index the `tool_use` inputs.

**3. Long artifacts will be clipped.** The default cap is 10,000 bytes per `tool_use` input and per `text` entry in a `tool_result`. Up to about 1 MiB each is available on request, so ask for the larger size where fuller text matters.

**4. The "typed by user" label is unreliable when skills are involved.** In local transcripts, skill content appears when the client sends it as message content, and nothing distinguishes it from other user text. Remote transcripts include skill content as well.

**5. Rename the "device activity" view.** Both transcript types contain user prompts as `text` blocks, assistant responses as text output only, and tool calls and results. For a local session, this amounts to the requests made of Claude and what Claude returned, which is different from a log of events on the machine.